**Verify, Done... which one finishes linking my cloud account to Anthropic, and in what order?**

**Verify** comes first. In Anthropic's Verification Portal, you click it after granting verification access in your cloud and, if the portal asked, saying what the AWS account or Google Cloud project is used for. Verification checks for exactly the setup that the portal showed you.

When the portal says that the account is linked, follow any further prompts and then click **Done**. That button opens the account's page, where the status should read **Linked**. If you see another status or an error, the Linked cloud accounts troubleshooting page has the fix.